**REVIEW.md in anthropics/terraform-provider-anthropic: review order**

REVIEW.md holds the review instructions for the Anthropic Terraform provider, the public beta provider that manages an Anthropic organization and Claude Managed Agents resources as code. It sets a fixed order: every pull request is reviewed for breaking changes first and for everything else second. The file gives its reason directly. Compatibility is what the repository "can least afford to get wrong", since people apply configurations and state that they wrote months ago, unattended, with the run gated on this command:

```
terraform plan -detailed-exitcode
```